**How extended context is billed in Claude Code**

Extended context, the 1 million token context window in Claude Code, is paid for in one of two ways on subscription plans. Where the plan includes it, as Max does for Opus 4.6 with 1M context, usage remains covered by the subscription. Where the plan reaches it through usage credits, as Pro does for that same model, the tokens are billed to usage credits.